**Where's the toggle for flagged messages, and what's the default?**

*Never touched any safety-flag setting in Claude Code. What does it do out of the box, and can I change it without editing JSON?*

Open `/config` and look for **Switch models when a message is flagged**. It offers two options, **Switch automatically** and **Ask each time**. The underlying settings key is `switchModelsOnFlag`, which you can also write into a User, Project, Local or Managed settings file.

By default the key is unset. In that state, when a safety classifier flags a request, Claude Code switches to the fallback model automatically, although in an interactive session it may ask you first. Setting the key to `false` gives you the pause, but flagged requests then end as errors where no dialog can show, such as `-p` runs.